**A fictional incident thread in the On-Call Kit: INC-2043**

Anthropic's GitHub repository anthropics/oncall-kit holds the On-Call Kit, which puts Claude in a team's incident channel to investigate alerts and post a first-pass diagnosis. The repository is marked as a reference implementation that is not maintained and does not accept contributions. Among its files is `test-fixtures/corpus/threads/INC-2043.md`, a short chat thread written to resemble a real incident. Its heading labels it as invented:

```
# INC-2043 — 2026-05-11 (FICTIONAL — test fixture)
```

The responder, the date and every technical detail in the thread are made up, so the file records no actual outage at Anthropic or elsewhere. Within the fiction, the events run in this order:

1. **An alert fires.** At 08:17 on the fictional date, `alerts-bot` reports that `artifact-store-errors` is firing and points to the #ci-alerts channel.
2. **A responder takes it.** The invented engineer Priya Shah writes that she is on it, then remarks that the problem "didn't match our usual patterns."
3. **A root cause is stated.** She attributes the errors to an artifact store cleanup job that deleted fresh cache entries.
4. **A fix is applied.** Her message reads "fix: fixed retention rule."
5. **The incident is resolved.** In a message marked +33m, she reports that metrics are back to baseline and closes it.

Only the bot and the one responder speak in the thread. The file carries a 2026 Anthropic PBC copyright line and the Apache-2.0 license identifier.